# Four wrong assumptions about tool events in Claude Managed Agents

These mistakes are easy to make in a TypeScript event loop over a Claude Managed Agents session (the beta `client.beta.sessions.events` methods).

**"Every custom tool call should be executed."** An `agent.custom_tool_use` event asks the client to run one of its own tools, but its `evaluated_permission` field governs what happens. With `"allow"`, the client runs the tool and sends the result. With `"ask"`, it sends a confirmation and runs the tool only after an approval. On deny, the client sends nothing at all, since the server replies to that call itself.

**"A rejected call still needs some kind of result."** Suppose the user says no to an `"ask"` call. The client sends `{ type: "user.tool_confirmation", tool_use_id: event.id, result: "deny" }` and is finished with that call. It neither runs the tool nor follows up with a `user.custom_tool_result`.

**"Idle means done."** A `session.status_idle` event has a `stop_reason`. When `event.stop_reason.type` is `"requires_action"`, the session is waiting for something from the client, and the loop has to go on reading. Any other stop reason allows the loop to end.

**"One case covers all tools."** Calls to built-in tools come as `agent.tool_use`, and calls to MCP tools come as `agent.mcp_tool_use`. A `case "agent.custom_tool_use"` sees neither, so they need a branch of their own, where `approve` is a function the developer writes:

```typescript
case "agent.tool_use":
case "agent.mcp_tool_use":
  if (event.evaluated_permission === "ask") {
    await client.beta.sessions.events.send(session.id, {
      events: [
        {
          type: "user.tool_confirmation",
          tool_use_id: event.id,
          result: (await approve(event)) ? "allow" : "deny",
        },
      ],
    });
  }
  break;
```

When nobody is watching the run, `approve` should lead to `deny`. It should never allow every paused call.